Vendors at a food-truck festival message a help bot about power hookups, setup hours and waste rules. Each time, the bot's backend reads the same vendor rulebook from disk and ships it along with the question.

Content that many Claude API requests share belongs in the Files API, which works on a create-once, use-many-times basis. The developer uploads the rulebook a single time and receives a `file_id`, a unique identifier for the stored file. From then on, each Messages request carries that ID in place of the content:

```json
{
  "type": "document",
  "source": {
    "type": "file",
    "file_id": "file_011CNha8iCJcU1wXNR6q4V8w"
  }
}
```

Two properties come with the stored copy. Any API key with access to the workspace can reach the rulebook, not only the bot's key. The file also outlives the requests that use it, remaining until someone deletes it or it reaches its configured expiration.